# Troubleshooting: a self-hosted Claude Code session stalls after its runner goes quiet

**Applies to:** Claude Code self-hosted environments (public beta, Team and Enterprise plans), where runner processes on your hosts execute cloud sessions.

**Background.** Anthropic's control plane queues each session. A runner with free capacity claims it, holds a lease on it, clones the repository, and spawns a child Claude Code process that streams events over HTTPS. Every poll from the runner refreshes the lease and acts as the heartbeat.

**Symptom: the session takes minutes to move to another runner.**
When polling stops, the lease lapses after about 60 seconds. The server can then need a few minutes, and sometimes longer, to requeue the session.

**Possible cause: polls are failing.**
Each poll request gets 10 seconds. If a request times out, is lost, or returns something the runner can't parse, the runner keeps serving its live sessions and retries after a second or two. Each further failure of those kinds doubles the gap, up to 20 seconds, and the gap shrinks when the lease is near expiry. Check for an intercepting proxy that answers the poll with its own page, which produces an unparseable response.

**Possible cause: the host was destroyed without a signal.**
Without `--retire-at`, such a kill looks exactly like a crash. The control plane records a lost worker instead of a clean release, and the session requeues to another runner. If hosts are destroyed at a known wall-clock time with no signal, or with a grace period too short to drain (a sandbox lifetime cap or spot-instance reclamation, for example), pass `--retire-at <epoch-seconds>` set a few minutes before that time. A turn that outlives the kill is still lost.